Getting, searching, creating and editing are the four operations named in the tools for Datadog notebooks available from Claude:

```
get_datadog_notebook
search_datadog_notebooks
create_datadog_notebook
edit_datadog_notebook
```

In the 24-tool list, only notebook tools have names that start with `create_` or `edit_`. The set comes with the Datadog connector, listed on Claude's marketplace for debugging and resolving issues using Datadog telemetry.